**Our admin controls plugins and hasn't enabled Human Resources. I guess I can't do the interview debrief workflow in Cowork until they do?**

You can go ahead now. The Human Resources plugin is optional for interview debrief synthesis in Claude Cowork, the workflow that turns interviewer scorecards into a brief for the panel. If your admin manages plugins and this one isn't available yet, skip the plugin step, because the debrief prompt works without it.

Put the scorecards, the role's competency rubric and the interview plan in a folder, point Cowork at it, and ask for the brief. What the plugin adds is a head start: recruiting skills such as `/recruiting-pipeline` that are already structured to compare scorecards against a rubric.